**Default workspace spend limit didn't stop everything**

*I put a monthly spend limit on our default workspace expecting a hard stop, yet playground use and agent sessions seem to carry on. Did I misconfigure it?*

Probably not. A spend limit on the default workspace might not count or halt certain usage in that workspace. That includes:

- Usage from the Claude Console, such as playground
- Claude Managed Agents sessions
- Claude Code or Claude Desktop usage, when a member signs in with a Claude Console account and uses the default workspace

Both things you noticed are on that list. The control that covers all of this usage is your organization's spend limit, so rely on that one when you need these kinds of activity included.